To let a Claude Managed Agents agent use in a later session what it wrote down in an earlier one, give it a collection of text documents it can read from and write to. Such a collection is a memory store. If tool calls run on your infrastructure in a self-hosted sandbox, the transfer is your worker's job, covering both the download into the sandbox and the sync back to the store.